# Worked Example: Tracing a Start-Video Click in a Win32 Zoom Video SDK Dialog

Consider a Win32 dialog with a start-video control and two video panels, written in the pattern that the Zoom plugin for Claude gives for the Zoom Video SDK on Windows. UI threading in this kind of app is handled by the Win32 message loop. WinForms apps use `InvokeRequired` for that job and WPF apps use `Dispatcher`.

```cpp
INT_PTR CALLBACK MainDialogProc(HWND hDlg, UINT message, WPARAM wParam, LPARAM lParam) {
    switch (message) {
    case WM_INITDIALOG:
        InitializeZoomSDK();
        PopulateDeviceLists(hDlg);
        return TRUE;

    case WM_COMMAND:
        switch (LOWORD(wParam)) {
        case IDC_START_VIDEO:
            g_pSDKManager->StartVideo();

            HWND selfVideoHwnd = GetDlgItem(hDlg, IDC_SELF_VIDEO);
            g_pSDKManager->StartVideoPreview(selfVideoHwnd);

            HWND remoteVideoHwnd = GetDlgItem(hDlg, IDC_REMOTE_VIDEO);
            g_pSDKManager->SubscribeRemoteVideo(remoteVideoHwnd, "");
            break;
        }
    }
    return FALSE;
}
```

Before the click, `WM_INITDIALOG` has initialized the SDK and filled the device lists. The overall flow puts four steps ahead of the click: calling `CreateZoomVideoSDKObj()`, initializing with params, creating and registering the custom delegate, and joining the session.

The click arrives as `WM_COMMAND` with `IDC_START_VIDEO`. Here `g_pSDKManager` is the app's SDK manager object. Its `StartVideo()` call comes first and corresponds to the SDK's `startVideo()`, which transmits the camera. `GetDlgItem` then returns the window handle (HWND) of the self panel, and the preview method passes it to `startVideoCanvasPreview` so the user sees themselves.

The remote panel's handle goes to `SubscribeRemoteVideo`. That method gets the session from `getSessionInfo()` and loops over `getRemoteUsers()` with `GetCount()` and `GetItem(i)`. For each user it obtains an `IZoomVideoSDKCanvas*` from `GetVideoCanvas()` and calls `canvas->subscribeWithView(hwnd, ZoomVideoSDKVideoAspect_Original, ZoomVideoSDKResolution_Auto)`. The SDK then renders directly to the panel HWNDs.